**Q: I'm new to Claude Tag. If I put our billing API token into a Bundle credential, can the session read the token and print it somewhere?**

The session never receives it from Claude Tag. A Bundle credential is a secret that a Claude Tag Bundle holds for an outside service, such as your billing API. When a session sends a request to that service, Claude Tag adds the credential to the request, and it does not give the secret to the session.

In the Claude API, a Bundle credential is represented by the `BetaClaudeTagBundleCredential` object. The beta Update Bundle Credential endpoint, `POST /v1/organizations/claude_tag/bundles/{bundle_id}/credentials/{credential_id}`, returns this object after it changes a credential.